One team at a publishing house reports that Claude Tag is having trouble reaching an outside service. Elena, the admin, downloads the network events for the whole organization and spends an hour in a spreadsheet deleting the rows that have nothing to do with the problem.

A filter in Claude Tag saves that step. The Claude Code 2.1.323 release (November 12, 2026) added a Scope filter to the Network events tab of Claude Tag's Activity page, so that admins can download one scope's events instead of the whole organization's.

Next time, Elena opens Claude Tag's Activity page, goes to the Network events tab, sets the Scope filter to the scope that she is investigating and downloads the events. The download holds that scope's events alone.